**Refund policy for Claude usage credits**

Usage credit purchases on Claude Pro, Max, and Ultra plans are non-refundable, with exceptions where local law requires a refund or in cases of fraud. Usage credits pay for Claude at standard API rates after a plan's included limits are reached. Separately, credits bought directly from Anthropic are refunded when you upgrade to Team in place, move a personal account to an organization, close it with Start fresh, or when it closes at a domain claim deadline.